**Q: What does `slack_parent_channel` mean in a Claude Tag response? Never seen it before.**

It means that you're reading a code channel, one that was started from another channel (its parent), and the value came from that parent. In the Claude Tag API (beta, Claude Enterprise organizations only), the parent is an additional inheritance level between the code channel and the workspace, but only while it's a public channel in the same workspace. Just two settings flow down from it: the instructions and the environment. The model, guest policy, reply mode and `enabled` don't come from the parent.

Code channels also differ in replies. Under the `mention_only` reply mode, Claude still replies there to a person's messages that don't mention it.